A school district's IT manager had one centrally provided tool in Claude Desktop. She repackaged it so that it would run on remote machines over SSH, and soon afterwards a developer mentioned that several personal tools he had set up long ago had reappeared in his coding sessions.

The cause is the now empty `managedMcpServers` list. When an administrator removes the last server from `managedMcpServers` in Claude Desktop, Code sessions again load the MCP servers that users define in Claude Code's own configuration, such as `~/.claude.json` or a project's `.mcp.json`. Moving the only managed server into a marketplace plugin, so that it runs on an SSH host, removes it from that list and has this effect. An administrator planning the move should check whether the server is the last entry, and expect user-defined servers to load again if it is.